Which directions should an admin follow once the Verification Portal is open? That depends on the platform carrying the company's Enterprise Frontier Safeguards (EFS) offering, because the terms-acceptance steps are written per platform. A company on AWS uses the ones for Claude Platform on AWS, while a company on Google Cloud uses the ones for Claude Models on Google Cloud (Anthropic managed).